**I ran my tool after a response that also had a pending server tool call. Can I attach a short note for Claude along with the output?**

Not in that message. When a Claude API turn mixes server tools (run by Anthropic) with client tools (run by you), the follow-up user message holds only `tool_result` blocks, one per client `tool_use` block:

```json
{
  "role": "user",
  "content": [
    {
      "type": "tool_result",
      "tool_use_id": "toolu_01PjgRJLbXrXEMZwDNYLnBqk",
      "content": "Linux demo-host 6.8.0-52-generic x86_64 GNU/Linux"
    }
  ]
}
```

Text placed after the results signals that the assistant turn is over. For a server tool that Claude called directly, the call stays unresolved and the request fails with a 400 `invalid_request_error`. The `server_tool_use` block itself gets no `tool_result`.